**Combining the two answers**

Promptable status on Claude Platform results from two answers about end customers (your own customers): whether they can instruct Claude in their own words, and whether they can get back whatever they ask for. Yes to both makes the offering promptable. No to one or both makes it non-promptable, but a "no" counts only if your product enforces it. A system prompt alone isn't enough for that. The product needs guardrails that make the offering non-promptable.